Plenty of tokens read from the prompt cache usually signals a plain hit, yet on the Claude Messages API it occasionally hides a late change in the prompt that an earlier `cache_control` breakpoint survived. The hidden change is a low-impact issue that should still be corrected. Cache diagnostics tells the cases apart on turns sent with a real `previous_message_id`: alongside a high `usage.cache_read_input_tokens`, a `null` `diagnostics` field marks the plain hit, and a `cache_miss_reason` whose `type` ends in `_changed` marks the rare case.